One user's untrusted code should ideally never sit near a key that can reach other users' sessions. In Claude Managed Agents (beta) with self-hosted sandboxes, an environment service key covers a single environment's work queue, so pooling all users in one environment gives that key access to all of their sessions. Consider a dedicated workspace and environment for each user or other trust boundary. Cloud platform workers use platform credentials instead, and on Google Cloud separate projects are needed. This practice is untrusted workload isolation.